**Q: My engineers get attached to agent setups they built months ago. Has DoorDash said anything about that habit?**

DoorDash co-founder and CTO Andy Fang addressed it in Anthropic's Office Hours interview with Boris Cherny, the creator of Claude Code. He said DoorDash has tried to get its teams to accept that "it's okay to throw away your idea." He acknowledged that engineers sometimes have a strong affinity for something they built that works. His reasoning was that model capabilities are changing so fast that people have to reimagine how they build, whether the thing in question is a personal setup or an agent they are developing.